**The user `content` array with search results and a question**

The `content` array of a user message in the Claude Messages API can mix `search_result` blocks with a `text` block. Every result has its own `source`, `title`, `content` and citation setting, and the question follows as plain text. All results in one request must share the same citation setting.

```json
{
  "role": "user",
  "content": [
    {
      "type": "search_result",
      "source": "https://docs.company.com/api-reference",
      "title": "API Reference - Authentication",
      "content": [{"type": "text", "text": "All API requests must include an API key in the Authorization header."}],
      "citations": {"enabled": true}
    },
    {
      "type": "search_result",
      "source": "https://docs.company.com/quickstart",
      "title": "Getting Started Guide",
      "content": [{"type": "text", "text": "Generate an API key from the dashboard."}],
      "citations": {"enabled": true}
    },
    {"type": "text", "text": "Based on these search results, how do I authenticate API requests?"}
  ]
}
```